The scope of fallback credit, a Claude Messages API beta (`fallback-credit-2026-07-01`) for retrying refused requests on another model, is limited to cache reads. Whatever the first model read from its prompt cache is billed at the read price on the retry, where it would otherwise be written to the second model's cache at a higher price. Nothing else is discounted: the refusal itself and the retry's other tokens are billed as usual.